An older self-hosted worker for Claude Managed Agents may raise as soon as it builds its `AgentToolContext` if it still passes the option that once lifted path limits on file tools. The fix is to name the directories explicitly: if the agent must read from `/data` in addition to its working directory, add `/data` to `allowed_roots`. The rejected option to delete is `unrestricted_paths`.